Katana Cloud Inventory in Claude supports bulk changes, according to the software's Claude marketplace listing, which titles the feature "Change things in bulk." The listing gives three examples. A user can restructure a catalog, swap a component in every BOM (bill of materials), or post the adjustments from a stocktake, meaning a count of stock, in one go.